Two requests land on Tomasz's desk in the same week. The operations lead wants the PHP ticket-triage service, which calls Claude through Vertex, to use an endpoint that spans the United States instead of a single region. A researcher wants to try a preview model from the same codebase. The project runs version 0.9.0 of the Anthropic PHP SDK (anthropic-sdk-php).

One upgrade covers both. Version 0.10.0 of the PHP SDK, released on 2026-04-07, added support for the Vertex US multi-region endpoint and for the `claude-mythos-preview` model. Tomasz raises the dependency to 0.10.0 or later. The European colleagues who ask for something similar need a newer release, because the Vertex EU region was added in 0.14.0 (2026-04-10).